**How do the upload step and the chat step connect in Claude's Files API? Using PHP, I can't see what links them.**

The file's ID links them. `$client->files->upload()` in the Anthropic PHP SDK returns an object with an `id` property. You place that ID in a `document` content block of your message, inside a `source` whose type is `file`:

```php
use Anthropic\Core\FileParam;

$file = $client->files->upload(
    file: FileParam::fromResource(fopen('upload_me.txt', 'r'), contentType: 'text/plain'),
);

$block = ['type' => 'document', 'source' => ['type' => 'file', 'fileID' => $file->id]];
```

Add `$block` to the `content` array of a user message sent through `$client->messages->create()`. The key is spelled `fileID`. If the file has expired, a message that references it fails. `$client->files` works without a beta header from SDK 0.43.0 onward.